**Q: Honestly, our executed contracts are all over the place, some in one folder, some in another. What will the commercial-legal plugin record for us during setup?**

For scattered storage or no single location, the cold-start-interview skill in Anthropic's claude-for-legal commercial-legal plugin tells Claude to note "manual upload." The agent that pulls recently signed deals then prompts the attorney each time it runs.

Other setups are recorded differently. If contracts live in a CLM (contract lifecycle management system), Claude is told to note the system name and what the "executed/signed" status is called in that system. If they live in Drive or SharePoint, it notes the exact folder path or shared link.